You asked for a change to one entry, assumed the similar entries would follow, and found them untouched. That result is expected from Claude Opus 4.8, which takes prompts literally and explicitly, particularly at lower effort levels. Unstated requests are not inferred, and an instruction is not silently carried over to other items. The fix is to name the scope outright, as in "Apply this formatting to every section, not just the first one".